A new paralegal started at nine, the law firm's administrator added her to the company directory at five past, and by a quarter past she still wasn't listed in the firm's Claude organization. The administrator, Tom, wonders whether something broke.

The delay fits how automatic syncing works under SCIM provisioning on the Claude Enterprise plan. Whenever the identity provider (IdP) pushes member or group updates (adds, removes, or edits) to WorkOS, the integration that connects the IdP to the organization, Claude Enterprise receives those changes automatically. The organization polls WorkOS for update events every minute and processes them in a queue. This method is eventually consistent: syncs typically complete within minutes, but they can take several hours during periods of high system traffic. Tom can wait for the queue, or run a manual sync with "Check for updates" at Organization settings > Groups.